**How did Carvana's wholesale platform team trial Claude Tag, and what access did it get?**

The team put Claude Tag in its intake and alert channels in Slack for two weeks, which Anthropic's case study calls the hardest test. Access was read-only and covered the resources an on-call engineer would typically consult, including work tickets, build history, and code. According to the case study, across five cases Claude Tag traced the initial report to its underlying cause and identified the relevant code instead of restating the symptom. Each case ended in one of three ways: a ticket filed, a pull request offered, or a fix deliberately not made.